**Summing assistant message usage gives me totals that are too high**

*Claude Agent SDK. I add up `usage` from every assistant message, and my token count balloons whenever Claude calls several tools at once. Is that a bug?*

It's expected behavior. When Claude uses tools in parallel, the SDK yields multiple assistant messages that share one `id`, and every one of them carries identical usage data. Adding them all counts the same request several times.

The fix is to remember which IDs you have already counted and skip repeats. The ID is `message.message.id` in TypeScript and `AssistantMessage.message_id` in Python. After deduplication, the input and cache token figures are accurate. Output tokens are a separate matter: the per-step `output_tokens` value is a placeholder even after deduplication, so take output counts from the result message.